**Webhook-triggered workers don't carry over to a self-hosted server**

No webhooks come from a self-hosted Claude Managed Agents server, so a worker design that waits for one to start doesn't work there. The other ways of running workers for self-hosted sandboxes do apply, using SDK workers or the `ant beta:worker` commands. Many deployments can skip the question: if the environment and workers supplied by the quickstart stack or by the Helm charts for Kubernetes cover your needs, you run none yourself.